A theater-ticketing company has blocked out a week to build the machinery that executes its refund-analysis agent's shell commands. Its agent server is already deployed on Kubernetes with the Helm charts.

The week may be unnecessary. On a self-hosted Claude Managed Agents server, running your own workers is optional. A worker runs an agent's built-in tools, such as `bash`, for the environment that it serves. Both standard deployments create an environment and run its workers: the quickstart stack creates one named `compose-sandbox`, and the Helm charts create one named `default`.

With `ANTHROPIC_BASE_URL` and `ANTHROPIC_API_KEY` set to the server's address and server API key, this command prints each environment's name and ID:

```bash
ant beta:environments list
```

The team can pass the ID of `default` when it starts a session. If those provided workers are all that the agent needs, the team can skip the setup for workers of its own.